**Q: Does the Compliance API only see things that run in Anthropic's cloud? Most of our Claude Code work happens on laptops.**

It covers both. The Compliance API can list the sessions that users run in Claude apps and agents, such as Cowork and Claude Code, and retrieve their transcripts. You need a Compliance Access Key for this, and the session endpoints serve Claude Enterprise data only.

Laptop work falls under local sessions, meaning sessions on users' machines. Their transcripts are captured while users are signed in with their Claude Enterprise account. Remote sessions have their own endpoints and include Cowork sessions started on claude.ai web or mobile and Claude Tag sessions started in Slack. The remote session endpoints carry a second request budget on top of the shared limit of 600 requests per minute.